**Q: Honestly, keeping track of which Claude models exist in which Google region is getting tedious. Does the Claude apps gateway have to be tied to one region?**

It doesn't. On a `vertex` upstream, which targets Google Cloud's Agent Platform, set `region: global` in `gateway.yaml` to use the platform's global endpoint instead of a regional one:

```yaml
upstreams:
  - provider: vertex
    region: global
    project_id: example-prod
    auth: {}
```

Google then picks an available region for each request, so you no longer follow per-region model availability yourself. Naming a specific region such as `us-east5` has the opposite effect: every request through that upstream is pinned to that region.